**A quieter startup notice and a more precise memory warning**

Claude Code 2.1.268, dated September 10, 2026, adjusted two messages. A user whose memory file was truncated could now read the number of lines dropped and the point at which the cut began, in the MEMORY.md truncation warning. A user with MCP servers awaiting authentication heard about each server a single time, not on every launch, through the notice "N MCP servers need authentication".